**Q: I've been running `/commercial-legal:amendment-history` on a stack of vendor amendments, and I gather it builds some kind of internal index first that I'm not meant to see. Is that right?**

Yes. The amendment-history skill, part of the commercial-legal plugin in Anthropic's claude-for-legal repository, tells Claude to build a working index of the documents before producing any output. This happens in the read-and-index step, where Claude extracts each document's type, execution date, parties and changed provisions. The instruction is "Use it internally to drive the output — do not show it to the user." What you receive is the finished product built on that index: either a summary of all changes or a trace of one provision.